config.json is the configuration file shown in the Zoom plugin's Meeting SDK Windows reference. It has five fields, all JSON strings: `sdk_jwt`, `meeting_number`, `passcode`, `video_source` and `zak`. The values below are the reference's samples; the meeting number is quoted as a string, and `zak` is left empty.

```json
{
  "sdk_jwt": "eyJhbGciOiJIUzI1NiIsInR5cCI6IkpXVCJ9...",
  "meeting_number": "1234567890",
  "passcode": "abc123",
  "video_source": "Big_Buck_Bunny_720_10s_1MB.mp4",
  "zak": ""
}
```